# Anatomy of one line: the override in the Claude Approvals starter policy

In a Claude Approvals policy file (`.claude/approvals.yml`), a rule's `override` key lists other verdicts, each under a condition. The starter policy's first rule contains one:

```yaml
  - purpose: "A change takes two people. When Claude's review passes, one is enough and Claude approves."
    paths: ["**"]
    verdict: { claude: comments, seats: 2 }
    override:
      - { if: "claude/code_review = pass", verdict: { claude: approves, seats: 1 } }
```

**Meaning.** For as long as `claude/code_review` reads `pass`, the requirement in this rule falls from two people to one. The author is allowed to be that one person, and Claude can approve the pull request.

**Quoting.** The condition `"claude/code_review = pass"` sits in double quotes, which every condition needs. The same requirement covers every purpose and every `paths` pattern, as the first two lines show.

**Items with `!`.** The quote style depends on position. Inside a condition, a `!` item takes single quotes. Anywhere outside a condition, it takes double quotes. Leaving one unquoted makes Approvals refuse the whole file.

**Case.** The keys `if`, `verdict`, `claude` and `seats` are lower case, and so are fixed values such as `approves` and `observe`.

**Spelling.** Approvals refuses a file that has an unknown key, so mistyping `override` as `overide` gets the file refused.